The maintainer of a university's course registration app spends much of his week approving trivial edits. He wishes routine changes could pass without him while riskier ones still waited for a human.

Claude Approvals, a beta agent in Anthropic's Claude Ship, handles this split. The team writes an approval policy as a file in the repository, and Claude Approvals applies it. If the policy allows, Claude can approve routine changes on its own; for certain scenarios, the policy can require deeper human sign-off. Anthropic says it works like a smarter CODEOWNERS file.

The decision can draw on a variety of signals. Teams can have Claude Approvals consider findings from Code Review, the reviewing part of Claude Ship, or classifiers that the team defines itself using natural language.